Dog owners chatting with a pet-supply store's helper notice a delay even after saying "thanks." The helper runs on Claude Opus 4.6 and queries a breed database on nearly every turn. Two lines left over from an older model explain it:

```text
Default to using the breed database.
If in doubt, use the breed database.
```

Tools that undertriggered (were called too rarely) on previous models are likely to trigger appropriately on Claude Opus 4.6, so "if in doubt" instructions now cause overtriggering. The second line should be removed. The first is a blanket default and works better as a targeted instruction:

```text
Use the breed database when it would enhance your understanding of the problem.
```

Prompt changes come first. Should Claude Opus 4.6 still be overly aggressive afterward, the developer falls back on a lower setting for the `effort` parameter.